A recruiter looks for an interview in which a candidate talked about relocating. The lookup by subject returns only a couple of weak matches, and neither is the call she remembers.

The Zoom plugin's zoom-mcp skill has three pieces of advice for sparse or low-quality results from `search_meetings`, the Zoom MCP server's meeting search tool. The first is to enable Smart Recording and Meeting Summary, the AI Companion features that the skill lists as prerequisites for useful recap data. The second is to widen the date window, which means moving the `from` and `to` values further apart. The third is to fall back to `recordings_list` if the user is really asking for post-meeting recording content.

If what the recruiter wants is the interview's recording, the third option applies. She can list recordings by user and date, then call `get_recording_resource` on the right one.